A holding company runs several subsidiaries as child organizations under one parent, and its controller, Gareth, collects each subsidiary's token totals by email every month.

One request with an API key created at the parent organization level can replace those emails. The Claude API's Get Token Usage By Dimension endpoint (beta; `read:analytics` scope or Admin API key) supports a parent's report across its children:

```
GET /v1/organizations/analytics/usage?starting_at=2026-04-01T00:00:00Z&group_by[]=organization_id
```

In each row, `group.organization_id` is the UUID of the child organization the usage belongs to. The field is null unless `organization_id` is in `group_by[]`, and the UUID can be reused in the `organization_ids[]` filter.

The report leaves out child organizations that have HIPAA readiness enabled. If all of the children have it enabled, the request returns a 400 error.